A city transit assistant running on a recent Claude Opus model has an evaluation set of rider questions such as "Is the Green Line delayed?". Too often the assistant replies without consulting its service-alerts tool, whose description reads only "Returns service alerts".

Recent Claude Opus models reach for tools more conservatively. The remedy in the Claude API is to put trigger conditions, the circumstances that call for the tool, into the tool's `description`. On these models that gives a measurable lift in the should-call rate, meaning how often the tool is called when it ought to be.

```json
"description": "Returns live service alerts. Call this when the rider asks about delays, closures or detours."
```

The first sentence says what the tool does, and the second says when to use it. Claude relies on this text when deciding whether to make the call.